A property management company's maintenance vendor now wants signed tokens instead of a fixed header value. The developer plans to edit the secret Claude already uses and flip it to the new method.

That edit isn't possible in the Claude Tag API, a beta for Claude Enterprise organizations only. An update that sends `auth` must carry the credential's `type`, and the type is fixed once the credential exists. A `bearer` credential can't become `oauth2_jwt_bearer`.

Replace it in two requests under `https://api.anthropic.com/v1/organizations/claude_tag/bundles/{bundle_id}`:

1. `DELETE /credentials/{credential_id}` removes the `bearer` credential.
2. `POST /credentials` adds the new one with `auth.type` set to `oauth2_jwt_bearer`.

Delete first when the hosts and path prefixes stay identical, because an exact duplicate within the Bundle returns `409`.